Hiro asks Claude, in a Claude Code cloud session, to install a library and then fetch a file from a partner's website. The install succeeds, the download doesn't, and a variable he expected isn't set. He has never touched any settings.

His session is running in **Default**, the cloud environment that onboarding sets up, and **Default** carries no configuration of its own. Its network access level is **Limited**, which lets sessions reach package registries and other allowlisted domains. That accounts for the working install, and a partner site outside the allowlist falls beyond that reach. **Default** also defines no environment variables and no setup script, so a session starts with just the pre-installed tools. For the partner domain and the missing variable, Hiro needs to configure an environment.